An outdoor gear retailer looks up relevant product reviews for each shopper question, pastes them into the prompt as "[1]", "[2]" and "[3]", and uses a regular expression to pull those markers back out of Claude's reply. The markers sometimes go missing.

This setup is a RAG pipeline (retrieval-augmented generation): a search step fetches passages, and the model answers from them. The Claude API has a search results feature for exactly this input. The pipeline passes what it retrieved as first-class content blocks instead of numbered text pasted into a prompt, and citation support is built into those blocks.

For the retailer, that means handing the retrieved reviews over as search results in the request and relying on the built-in citations to connect answers to reviews, in place of the bracket convention and the regular expression that parses it.